**An Admin API key cannot list federation issuers**

Holding an Admin API key is not enough to read an organization's federation issuers through the Claude API, because that kind of key is not accepted for the call. What the request needs instead is an OAuth access token, and the token's scope must be `org:admin`. This requirement belongs to List Federation Issuers, the endpoint at `GET /v1/organizations/federation_issuers` that returns the issuers in your organization.